**Branching on External Storage verification failures in the Claude API**

Code that reacts differently to each failed verification check on a registered bucket needs a name to branch on. The Claude API's External Storage beta supplies one, such as `versioning`, as a bare name that carries no data. The set is open, since more names may be added, and a check that the API leaves unnamed is reported as:

```
"other"
```

This name is found in the `check` field of the `BetaExternalStorageFailedCheck` object.